**Q: A colleague told me to "just make it a skill" after I explained the same workflow to Claude three times this week. What is a skill? We're on Claude Desktop in Claude for Government.**

In Claude Desktop for Claude for Government, a skill is a set of instructions that Claude loads when a task matches it. The skill can also carry scripts and resources alongside those instructions, but both are optional, so a skill made of instructions alone still counts.

Your colleague's suggestion fits your situation well. The purpose of a skill is reuse: you teach Claude the workflow one time, and later tasks that match it draw on the same instructions, so you stop explaining the process from scratch in each conversation.